**Scope of `inputRequests` and `requestState`**

`inputRequests` (the server's map of requests for the client) and `requestState` (the server's opaque context string) arrive in an MCP `InputRequiredResult` and affect one thing: the client's retry of the original request. In the Multi Round-Trip Requests pattern of the 2026-07-28 specification, they MUST NOT be used for any other request that the client may be sending in parallel.